`"thread": {"type": "continue", "previous_message_id": "<previous id>"}` extends an existing message thread, the beta server-held conversation in the Claude Messages API. Include only messages added since the last response, and omit `system` and `tools`, since the thread retains them from the create request. The new response's `id` feeds the following turn. In this Python SDK call, `first` is the response that created the thread:

```python
client = anthropic.Anthropic()

second = client.beta.messages.create(
    model="claude-opus-5-6",
    max_tokens=1024,
    messages=[
        {"role": "user", "content": "How long does standard shipping usually take?"}
    ],
    thread={"type": "continue", "previous_message_id": first.id},
    betas=["message-threads-2026-08-12"],
)
```